**When my tool's backend goes down, I figured I'd just let the exception bubble up so the agent sees it. Fine?**

That approach will crash the agent. With the Claude Agent SDK, an uncaught exception in an `@tool` handler (the Python function that implements a custom tool) is not something the agent can work with. Real APIs time out, apply rate limits and return 500 errors, so the handler has to expect them. Catch the failure and return a helpful error message in the `text` field of the tool's result rather than raising. The agent can act on a message such as "search failed, try again". This is the approach that the Agent SDK workshop (`anthropics/agent-sdk-workshop`) recommends for any tool connected to a real API.